# Questions owners ask about managing Cowork

These answers apply to Claude Team and Enterprise organizations in which members still see Chat and Cowork as separate options.

**Can I decide which plugins members get?**
Yes. Owners can require plugins, install them by default, make them available, or hide them.

**Can the Cowork home screen show our company's branding?**
It can. Owners add company branding to the home screen in **Organization settings**.

**We're on Enterprise and use custom roles. What happens when a role grant and the connector approval setting disagree?**
The most restrictive layer wins. The setting in question, **Allow "Always allow" for connector tools**, controls whether members can skip per-task approval for connector tools that can make changes. On Enterprise plans it works alongside custom role grants, so turning it on doesn't override a more restrictive grant, and a permissive grant doesn't override the setting while it is off.

**Can our security team see which tools Claude called and what members approved?**
Owners can stream Cowork events through OpenTelemetry to SIEM and observability tools. The events give visibility into tool calls, file access, human approval decisions, and more.

**Does that OpenTelemetry stream count as our audit log?**
No. For compliance purposes, OpenTelemetry streaming doesn't replace audit logging.